**Q: Which data can the WorkOS connector for Claude read?**

The WorkOS connector's listing in the Claude marketplace names these kinds of data that Claude can query:

- organizations
- users and memberships
- SSO (single sign-on) connections
- Directory Sync directories and users
- roles, permissions and groups (RBAC, role-based access control)
- audit logs and events
- AuthKit applications (AuthKit is WorkOS's user management offering)
- domains
- webhooks

The listing ends that list with "and more," so it is not exhaustive. What a given query can reach depends on who is asking, because Claude acts with your own WorkOS identity and permissions and works only within a single environment.